**Q: We already use inference hooks with Claude Enterprise. My understanding is that the new file checks start automatically and always send the whole file to our tools. True?**

Neither part is true. File checks are off by default for existing inference hook customers. Sending file content is also a separate setting, so your organization can check Microsoft Purview sensitivity labels without sending the file itself. File checks let the data security tools connected through inference hooks allow or deny a file when someone attaches it in a chat or project. Anthropic listed them as beta on December 9, 2026, with availability varying by organization, and said they don't cover every file or every Claude surface.